**Q: I sized `max_tokens` to match the longest answer I expect from Claude. Thinking is counted separately, isn't it?**

It isn't. In the Claude API, `max_tokens` caps the total output of a request, with thinking and response text added together. A value sized for the visible answer alone leaves nothing extra for thinking, so set it high enough to hold both.

You can detect when the limit was too tight. A response that reaches the cap stops there and reports:

```text
stop_reason: "max_tokens"
```

Seeing that value means the combined thinking and text hit your ceiling, even if the visible reply is shorter than the number you chose.